**Q: Our third-party Claude Desktop deployment uses a gateway with `inferenceGatewayAuthScheme: "x-api-key"`. Do I also have to set `disableNonessentialTelemetry` to stop Claude Code's background calls to `api.anthropic.com`?**

Not for Code and Cowork sessions on a current build. Claude Desktop v2.9939.2 (2026-09-24) changed third-party (3P) Code and Cowork sessions on a gateway configured with `inferenceGatewayAuthScheme: "x-api-key"` to send no nonessential Claude Code traffic to `api.anthropic.com`. That traffic consists of usage telemetry, error reports, and release-note and registry fetches. These sessions behave as they do when `disableNonessentialTelemetry` is `true`. The change was tied to the `"x-api-key"` scheme specifically, so it applies only to gateways configured with that value.